**I've rolled out plenty of enterprise tools. My assumption is that with Claude Enterprise you hook up identity first and then divide access by team. Is that how Anthropic teaches it?**

That matches the order Anthropic presents in its webinar "Configuring Claude: Guidance for Enterprise Admins." Under the topic of identity and access, it teaches admins to connect SSO and SCIM, and then to use groups and custom roles to give each team the right access and tools. The two parts come in sequence: SSO and SCIM are connected first, and groups and custom roles are what you use afterward to fit access and tooling to each team. Anthropic's Customer Success team presents the session, largely through demos.